Product photos in an online shop go through a background-removal job that can take many minutes per catalog. The developer wants Claude to start the job and hear back later, but each "still running" reply fails with the Messages API's 400 error ``a `tool_result` for a call made by a program``.

The cause is who makes the call. With programmatic tool calling, code that Claude wrote calls the tool, and a call made by code can't be async, so its result can't have `status: "running"`. A direct call from Claude can be async.

The developer changes the slow tool's definition so that Claude calls it directly, either by leaving the `allowed_callers` field out or by setting it like this:

```json
"allowed_callers": ["direct"]
```

The tool must stay defined as a custom tool, and a request with a running or late result also needs the wait tool in `tools`.